# How the iMessage Channel Plugin for Claude Code Decides What the Assistant Sees

The iMessage channel plugin for Claude Code, kept in the anthropics/claude-plugins-official repository, reads the Mac's Messages database directly from `~/Library/Messages/chat.db`. That database is not limited to conversations meant for the assistant. Every text sent to the Mac, from any contact and in any chat, arrives at the plugin's access gate, the check that selects which conversations the assistant should see.

One kind of message skips the gate. Self-chat, a conversation you start with yourself in Messages on any device signed into your Apple ID, reaches the assistant with no setup. Everyone else falls under the default `allowlist` policy: nothing from another sender passes until their handle, the phone number or Apple ID email that identifies them, has been added.

```
/imessage:access allow <address>
```

To recognize self-chat, the plugin's server learns your addresses at boot from two fields in `chat.db`, `message.account` and `chat.last_addressed_handle`. This creates an ambiguity, because your input and the server's own replies are both recorded in `chat.db` as from-me. The server resolves it by keeping a 15-second window of recently sent text and matching messages against that window.

All access state lives in one file, `~/.claude/channels/imessage/access.json`, and the `/imessage:access` skill commands work by editing it. The server reads the file again on each inbound message, so a change takes effect without a restart. Setting `IMESSAGE_ACCESS_MODE=static` changes that behavior and pins the configuration to whatever was on disk at boot.